"Zero means no cap, so the setting can't be the cause," writes a developer whose telescope-scheduling agent just lost a months-old session. The self-hosted Claude Managed Agents server has this in its settings file:

```yaml
limits:
  max_event_read_bytes: 0
```

That reading is mistaken. For `limits.max_event_read_bytes` (environment variable `CMA_LIMITS__MAX_EVENT_READ_BYTES`), `0` is the default, and it tells the server to derive the limit from the container's memory limit. Some other settings, such as `limits.max_streams_per_session`, do treat `0` as no limit, but this one does not.

The limit is the most bytes of one thread's events that the server reads into memory. When a turn reads a thread that is larger, the session ends permanently. The `event read limit` line in the startup log shows the value in effect, and raising the container's memory limit is the way to increase it.